Backend developer Oleg tries to bring a new teammate into his API design workspace in Claude and finds he can't add anyone. A message reads "Project sharing is turned off by your administrator."

Owners can turn off project sharing for an organization on Claude's Team and Enterprise plans, and on Enterprise plans they can also turn it off for specific roles. While it is off for Oleg, he can still open a classic project's "Share" menu, but he can't add new users or groups. He can still change or remove existing access. Projects that are already shared stay shared, and users who already have access keep it, with one exception: if sharing is off for the whole organization, public projects become private. To add the teammate, Oleg should contact his admin.